Bank reconciliation, in the `reconciliation` skill of Anthropic's finance plugin (anthropics/knowledge-work-plugins), compares the general ledger (GL) cash balance to the bank statement balance, both taken as of the same period-end date. The process identifies outstanding checks, meaning checks issued but not cleared at the bank, and deposits in transit, meaning deposits recorded in the GL but not yet credited by the bank. It also picks out bank charges, interest or adjustments not yet recorded in the GL. Both sides are then reconciled to an adjusted balance.